Old case records tend to overrepresent the common paths and seldom say why an outcome was reached. For that reason, Anthropic's forward deployed engineers say that an agent whose evals begin from such records usually needs extra work later, during production shadow mode, when it handles live cases beside the existing process with nobody acting on its results. Their playbook still allows the approach when a team cannot get early read access to live data: start from historical cases and have subject matter experts write in the reasoning for each one.